`text_editor_code_execution_tool_result` is a content block of the Claude Messages API. It has a `tool_use_id` string, an optional `cache_control`, and a `content` object. Four types are allowed for that object: `text_editor_code_execution_tool_result_error`, `text_editor_code_execution_view_result`, `text_editor_code_execution_create_result` and `text_editor_code_execution_str_replace_result`. The example below uses the create form, whose one data field is a boolean.

```json
{
  "type": "text_editor_code_execution_tool_result",
  "tool_use_id": "TOOL_USE_ID",
  "content": {
    "type": "text_editor_code_execution_create_result",
    "is_file_update": false
  }
}
```